**Workflow of the Zoom Recording Download Pipeline**

The Recording Download Pipeline, documented in the partner-built Zoom plugin in anthropics/knowledge-work-plugins, runs in five steps:

1. The meeting ends and its cloud recording completes.
2. Your endpoint receives the `recording.completed` webhook.
3. You download the recording through the API.
4. You upload it to your storage.
5. Optionally, you delete it from the Zoom cloud.

The fifth step is the only optional one, and the plugin's example code places that deletion after a successful upload.